# FAQ: why is something missing from a Claude organization data export?

Primary Owners of Team and Enterprise plans can export their organization's conversation data and user data. Several absences from that export are expected.

**Where is the spreadsheet Claude built for our team?**
Word, Excel, PowerPoint, and PDF files that Claude creates are excluded from data exports. Users can download them from the chat for as long as the files are available. An Enterprise organization that uses the Compliance API may also be able to retrieve them.

**A project was deleted last week. Will today's export have it?**
No. Once messages, files, or projects are deleted, exports initiated afterward leave them out. This holds whether a user deleted the item manually or enterprise retention settings removed it.

**Why does an older artifact have no entry in the artifact list?**
It may be a legacy artifact, which is one made in a chat before September 16, 2026. Legacy artifacts are not listed, though their text is usually in the chat where they were made. Deleted artifacts are also missing from the list.

**What does the list show for the artifacts it does cover?**
Each one has a link. Details such as title, description, type, dates, view counts, and how many people it is shared with can appear as well.

**Is security center attestation data in the export?**
No, organization data exports don't include it.